AI Fluency for Small Businesses is a Claude Academy course that takes the 4D Framework and its loops and applies them to three kinds of work: research, business data and everyday workflows. The course's final quiz, which has 7 questions, returns both to the framework itself and to how the course applies it in those three areas.